The firmware team behind a greenhouse monitor calls the Claude API directly over HTTP, with no SDK on the device. Their first attempt at a streamed reply hands the entire response body to a JSON parser, and the parser fails on the opening line.

A Claude API stream fetched over raw HTTP is not one JSON document. It arrives as Server-Sent Events (SSE), a series of small text records. Every event has an `event:` line that names its type and a `data:` line that holds JSON, and the JSON's `type` field repeats the name:

```
event: content_block_delta
data: {"type":"content_block_delta","index":0,"delta":{"type":"text_delta","text":"Hello"}}

event: message_stop
data: {"type":"message_stop"}
```

The fix is to read the body event by event and parse only what follows `data:` as JSON. Since the name appears twice, the device can dispatch on either the `event:` line or the `type` field. An SDK such as the TypeScript one hands over ready-made event objects instead.